`toolset_name` travels in both directions with Claude's computer use toolset, `computer_toolset_20260801`. Calls to member tools (single actions such as `left_click` or `type`) arrive with the value `"computer"`, and their results must repeat it. The Claude API rejects a result that drops the field, and also one whose toolset differs from the toolset on its `tool_use` block.

```json
{
  "type": "tool_result",
  "tool_use_id": "toolu_01Ppr3sZ3TnE9m6VUu4RyH2K",
  "toolset_name": "computer",
  "content": [{ "type": "text", "text": "OK" }]
}
```